**I'm new to the Claude API and building a chat app. I don't want my users to see Claude's reasoning text. Do I have to turn thinking off to get rid of it?**

You don't. Hiding the text and turning off the reasoning are separate controls. To keep thinking text away from users, set `display` to `"omitted"` in the thinking configuration, and leave thinking on.

Turning thinking off is a bigger change: Claude then answers with no reasoning first, which lowers quality on tasks with several steps, and many Claude models don't permit it. The two settings also aren't combined. When `thinking.type` is set to one of the off values, `"disabled"` or `"between_tools"`, the `thinking` object takes no other field. For a concern that is only about what appears on screen, `display` set to `"omitted"` is the setting you want.